A build that hangs, perhaps with child processes of its own, raises several questions for an async tool loop on the Claude Messages API. Does the work have a deadline, so that its call ends? Can the cleanup code stop it along with its children? How long may one `wait` call be held? After Claude ends its turn, does the loop wait longer than the slowest tool needs? The application sets all of these limits. In Anthropic's Python tutorial, the 600-second cap on one wait is `MAX_WAIT_SECONDS`, and the 1800-second cap after an ended turn is `MAX_IDLE_SECONDS`.